**Q: I often start Claude Code in one repo and then pull in a second folder halfway through. I'd love to run a bit of setup automatically whenever that happens. Is there an event for it?**

There is: the `DirectoryAdded` hook, added in Claude Code 2.1.219 (July 24, 2026). It fires after a new working directory has been registered in the middle of a session. Two actions trigger it. One is the `/add-dir` command, and the other is the SDK's `register_repo_root` control request. In both cases the hook runs after the registration, so attach your setup step to `DirectoryAdded` and it covers both routes.